**Should my Claude Tag API client handle new errors once read-only mode is enabled?**

*Our owner is flipping on read-only mode next sprint. I maintain the sync script and want to know whether to add a separate code path for rejected writes.*

You can leave the script as it is. Every Claude Tag API endpoint responds the same way whether Claude Tag read-only mode is on or off, so turning it on doesn't restrict the calls your script makes. The same applies to a Terraform configuration that calls the API.

The mode is an organization setting aimed at people: it makes claude.ai and Slack refuse most manual changes to Claude Tag. Your sync script goes through the Claude Tag API, which is in beta and available to Claude Enterprise organizations only, and it will see no difference in responses.